Who walks into a law school clinic, what they are facing, which languages they speak other than English, and whether they are referred by legal aid, court self-help centers or community organizations are all things Anthropic's legal-clinic plugin asks a professor during setup. It also wants the clinic's name and school, along with counts of students, active cases and supervising professors or attorneys. These questions sit alongside the practice-area question in Part 1 of the `/legal-clinic:cold-start-interview` skill.